**Q: I came across something called tres-finance-plugin in the anthropics/claude-plugins-community repo. What is it for?**

It is the TRES Finance plugin for Claude Code. Its README, in the `tres-finance-plugin` folder of the GitHub repository anthropics/claude-plugins-community, describes it as the official TRES Finance plugin for Claude Code and names three areas that it covers: blockchain accounting workflows, ledger management and transaction analysis.

The work is divided into skills kept under the plugin's `skills/` directory. Among those the README lists are `tres-tx-story` for a transaction flow diagram and explanation, `tres-recon-gaps` for resolving reconciliation gaps, and `tres-export-3rd-party-contacts` for exporting unidentified counterparties to XLSX.